**Why didn't `updated_at` change after new messages?**

*I sort projects by `updated_at` from the Claude Compliance API to find recent activity. One project got messages all morning and its timestamp hasn't moved. Bug?*

That is expected if the project has `is_coordinated` set to true, which means its conversations are remote sessions. For such a project, `updated_at` moves only when the project's own record changes. A message sent in one of its sessions leaves the timestamp alone, so it won't work as a signal of session activity.

The response from `GET /v1/compliance/apps/projects/{project_id}` carries two related date-time fields: `created_at` is when the project was created, and `updated_at` is when it was last updated.